Before approving a project, the technical lead of a hotel housekeeping scheduler fills in a short form: how mature is the option that lets an agent's commands run on company servers, and through which providers can the team reach it?

The option is self-hosted sandboxes, part of Claude Managed Agents, and its status is beta. The Managed Agents beta header is `managed-agents-2026-04-01`. Three platforms offer the feature, each in beta:

- the Claude API
- Claude Platform on AWS
- Claude Models on Google Cloud (Anthropic managed)

The form should carry two notes. On Claude Models on Google Cloud (Anthropic managed), the team writes its own worker, the process that claims queued sessions, against the Environments Work endpoints. On the cloud platforms, a worker authenticates with that platform's credentials, and environment keys generated in the Claude Console don't work.